**Q: Getting a 400 on computer use requests since switching to `claude-fable-5-2` on the Claude API. Tool is `computer_20251124`. Why?**

Claude Fable 5.2 rejects that tool. `computer_20251124` is the earlier computer use tool, and Claude Fable 5.2 answers it with a 400 error on every platform except Amazon Bedrock. The Claude API falls under that rule, as do Claude Platform on AWS, Google Cloud and Microsoft Foundry. It is one of four breaking changes between Claude Fable 5.1 and Claude Fable 5.2.

To fix it, declare the computer use toolset, `computer_toolset_20260801`, in place of the old tool. Amazon Bedrock is the only platform where Claude Fable 5.2 doesn't return this error for `computer_20251124`.